`/claude-api migrate`, part of the `claude-api` Agent Skill, performs fallback setup by adding code that retries refused requests. The retry uses server-side fallback (typically `fallbacks: "default"`), the SDK middleware, or a fallback credit. Fallback setup applies to these target models:

* Claude Fable 5.2, Claude Fable 5.1 and Claude Fable 5
* Claude Opus 5.6, Claude Opus 5.5 and Claude Opus 5
* Claude Sonnet 5.6 and Claude Sonnet 5.5